`repsActive` and `repCount` are the adoption metrics in the Common Room plugin's manager-report skill. According to the skill, `repsActive` counts reps with any action or page view, and `repCount` counts the reps covered by the query. Both run with the empty grouping, and `repCount` can additionally be grouped by `team`:

```
groupBy: []
```

The skill uses the pair to answer a manager who asks how many of their reps use Common Room.